**I'm new to this, and my purchase numbers in Meta don't line up. Someone said events might be counted twice. Does Facebook Ads Optimizer - Automations.app have anything for tracking problems like that?**

It does. The plugin, listed in the Claude marketplace, includes a skill named `facebook-ads-conversion-qa` that reviews Meta Pixel and CAPI, which is short for Conversions API. The review covers event coverage, duplicate events, diagnostics, purchase values and measurement discrepancies, so both your double-counting worry and the mismatched numbers fall within its scope. One condition applies: the skill uses owner-provided evidence only. The review therefore rests on the material the owner supplies.